Adding a credential to a Claude Tag Bundle records a rule event in the Activity Feed as well as `ccr_agent_proxy_credential_created`. In event names, a proxy rule covers either a domain entry or the hosts and paths that get a Bundle credential, so the new credential produces `ccr_agent_proxy_rule_created`. Later changes to its hosts or paths produce `ccr_agent_proxy_rule_updated`. The fields match those used for domain entries, such as `hosts`, `methods` and `action`. Use of the Claude Tag API (beta) requires a Claude Enterprise organization.